Removing Anthropic's access to a bucket you no longer use for Claude should not be your first cleanup step, even when all of the bucket's contents have passed the retention period. Try to delete the bucket's storage destination. Where that deletion isn't possible, contact the Anthropic account team ahead of revoking access. This order applies when retiring customer-owned storage used for the beta Enterprise Frontier Safeguards program.